The concurrent subagent limit in Claude Code, the cap on subagents running at once in a session, doesn't apply the same way to every run. Forks started with `/subtask` and resumed subagents count toward the limit, but it doesn't block them. Ultracode sessions are exempt from it. Workflow agents and agent team teammates aren't counted toward it.